**Q: What first convinced Semgrep that AI could be useful for security scanning? Was there a specific experiment?**

There was, and it involved passwords. Bence Nagy, Staff Engineer at Semgrep, described the company's first breakthrough in Anthropic's case study as a test of whether an AI model could distinguish actual leaked passwords in code from harmless placeholders like this one:

```
password=REPLACE_PASSWORD_HERE
```

Traditional security tools flag both the real password and the placeholder as vulnerabilities. Semgrep found that AI could accurately determine which alerts were genuine security risks and which were false alarms. The case study does not say which model was used in that test. The result prompted Semgrep to explore how AI could transform its entire security platform so that teams focus on legitimate issues.